Anthropic's Responsible Scaling Policy ties product releases directly to security commitments, according to the company's article "How Anthropic's cybersecurity team built a threat detection platform with Claude Code." The article draws a consequence for the Detection Platform Engineering team, a defensive security group led by Jackie Bow: the team helps determine what Anthropic can safely ship.